Install and sign-in steps placed ahead of a security scan in GitHub Actions run for pull requests from forks too, so each of them needs a guard:

```yaml
        if: github.event.pull_request.head.repo.full_name == github.repository || !github.event.pull_request
```

Two GitHub settings should also stay off: "Send secrets to workflows from pull requests" and "Send write tokens to workflows from pull requests". Both instructions come from the guidance on external branches (branches in another repository) in the CI guide of the Claude Security plugin for Claude Code.